**Two places where Team and Enterprise data is kept**

Data sent through a Claude Team or Enterprise plan is held in more than one place. One is the conversation history inside the product, where prompts and conversations remain viewable and where users can delete chats from view. The other is out of that view and has its own retention terms, which the Anthropic Privacy Center covers in separate guidance: Anthropic's backend systems.